**Q: Someone said Claude Code has a hook that can go beyond noticing a mid-session settings edit and actually block it. Is that real?**

It is real. Claude Code 2.1.49 added the `ConfigChange` hook event. A hook event is a point at which Claude Code fires the hooks configured for it, and `ConfigChange` fires when configuration files change during a session. The changelog names two things this enables: enterprise security auditing, and optional blocking of settings changes. Blocking is described as optional, so `ConfigChange` can serve for auditing configuration file changes without blocking them.